**What fallback should the default branch use when the Compliance API Security posture endpoint sends a value my code doesn't know?**

More `status` and `rating` values can be added, so plan three fallbacks. Count a control with an unknown `status` by its `rating`. Read an unknown `rating` as not Passed. Read an unknown attestation `state` as not in effect.

Testing for the known good values gives you all three. In Python:

```python
def is_passed(control):
    return control["rating"] == "passed"

def attestation_in_effect(attestation):  # a non-null attestation object
    return attestation["state"] in ("in_force", None)
```

`is_passed` ignores `status`, so a new status needs no code change, and a new rating returns `False`. A `null` `state` is a known value that means in effect, which is why `None` is listed.